**`allowedWorkspaceFolders` in the Restricted and Locked down profiles**

In Claude Desktop on third-party (3P), the configuration key `allowedWorkspaceFolders` has the same value in two of the example security profiles, Restricted and Locked down:

```json
[{"path":"~/Documents/Claude"},{"path":"~/Claude/Projects"}]
```

The list names two folders. Its second entry, `~/Claude/Projects`, is the location where Claude Desktop keeps project files by default, so both profiles allow the default project folder alongside `~/Documents/Claude`.